`manual` and `auto_accept` are two values of `tool.accept_decision` on the `agent.tool_execution` span that the Claude for M365 add-in sends to a custom OpenTelemetry collector. `manual` means that the add-in required the user's approval before the tool ran; if the user declined, or pressed Stop before answering, the span has `tool.success` `false` and `tool.error_type` `user_rejected`. `auto_accept` means that no approval was required when the tool started. It applies to most tools that only read, to most built-in edit tools in "Accept all edits" or "Skip all permissions" mode, and to a connector tool once the user has chosen to always allow that connector's tools.